**To be explicit, I copied `speed: "fast"` from my request into each `fallbacks` entry, and now I get a 400. It worked before. What happened?**

One of your listed models probably has no fast mode. Server-side fallback (Claude API beta) treats the two locations differently.

When `speed: "fast"` comes from the request and the fallback model doesn't support it, that attempt runs at standard speed. This holds for both `server-side-fallback-2026-07-01` and `server-side-fallback-2026-06-01`. When it's written on the entry for a model without fast mode, it's an invalid value and returns a 400 error.

Remove `speed` from that entry. To see which speed was used, read `usage.speed`, the only resolved setting of an attempt that the response reports.